# Code review: requests to the Claude for Government Compliance API

A collector is meant to read role changes, oldest first, from the Compliance API, the audit event feed of Claude for Government. Its first two requests (headers omitted) were submitted for review:

```http
GET /gateway-api/v1/compliance/activities?activity_types=user.role_changed&since=2026-07-01T00:00:00+02:00&order=asc&limit=10000

GET /gateway-api/v1/compliance/activities?activity_types=user.role_changed&after_id=<first_id>&before_id=<last_id>
```

**The type filter does nothing.** Without brackets, `activity_types` is ignored by the API, and so is `actor_ids`. The working names are `activity_types[]` and `actor_ids[]`, repeated once per value.

**The offset is not encoded.** `since` accepts an RFC 3339 timestamp or epoch seconds, but a `+` in a hand-built URL has to be `%2B`. The same holds for `until`, for the aliases `created_at.gte` and `created_at.lte`, and for the exclusive bounds `created_at.gt` and `created_at.lt`.

**The page size is out of range.** `limit` runs from 1 to 5000 events and is 100 when left out.

**The cursors are swapped and combined.** Cursors are opaque values taken from the previous response. `after_id` takes `last_id` and continues; `before_id` takes `first_id` and pages in the other direction. One request cannot carry both.

**The second request drops `order`.** The default is `desc`, newest first, while the first page used `asc`, oldest first. Every page should send the same value, since `after_id` continues in that order and `before_id` goes back the other way.

Corrected version:

```http
GET /gateway-api/v1/compliance/activities?activity_types[]=user.role_changed&since=2026-07-01T00:00:00%2B02:00&order=asc&limit=5000

GET /gateway-api/v1/compliance/activities?activity_types[]=user.role_changed&since=2026-07-01T00:00:00%2B02:00&order=asc&limit=5000&after_id=<last_id>
```